Skill activity under Chat and Cowork unified, where Cowork's features run inside claude.ai chat, is measured the same way as ordinary chat and Cowork activity in Get Skill Usage (`GET /v1/organizations/analytics/skills`), the Claude API endpoint that requires a Claude Enterprise plan and the `read:analytics` scope. Expect a typical error below 2% when querying a date range, and null when no distinct count can be computed. The conversation measure from `chat_metrics` reappears as `chat_cowork_unified_metrics.chat.distinct_conversation_skill_used_count`, while the session measure from `cowork_metrics` reappears as `chat_cowork_unified_metrics.sessions.distinct_session_skill_used_count`.